**Choosing between a skill and the legacy commands path**

A team that wants a custom command such as `/ship` in Claude Code should create it as a skill, because skills are the recommended form. In that case Claude Code writes a `SKILL.md` file to `.claude/skills/ship/`. An older location for custom commands also exists, and Claude Code continues to support it although it is considered legacy. That path is `.claude/commands/`.